**The `planning-goals` skill: purpose and framing**

Anthropic's GitHub repository anthropics/commerce-agents defines two agents built on Claude: a shopping agent that a business embeds in its app for customers, and a merchant agent for back-office staff. One of the shopping agent's skills, stored at `shopping-agent/skills/planning-goals/SKILL.md`, holds the instructions for planning a set of items toward a goal such as an event, a trip or a project. It applies where the request comes together only as several purchases with a structure between them, and to later changes in a plan already presented. A single item, however carefully chosen, does not need it.

The skill states its target directly: "Hand back a plan the customer can take in at a glance, change one piece of, and act on when they choose." Steps are settled first and items are attached to them afterward. The instructions fall into four parts: Frame it, Fill it, Show it and Change it.

Framing rests on five facts: the goal, who it involves, where it happens, when it must be ready, and the budget. Claude is told to take whichever of these the request and the customer's profile supply. Each missing fact gets a stated round-number assumption, such as "sized for two" or "no budget given, so mid-range picks", which the customer can correct in a word.

The goal is then cut into three to eight steps. The cuts follow the lines the customer will work in (a day, a person, a room or a phase), and each label uses the customer's own words. If a budget has been stated, Claude is to divide it across the steps in round numbers, show that split, and put the larger shares on the steps that carry the goal.